**`--source-group` in the Claude apps gateway ingress rules**

The `--source-group` option of `aws ec2 authorize-security-group-ingress` links the security groups in the Claude apps gateway AWS example. The gateway rule names the load balancer's group as its source, and the database rule names the gateway's group. The load balancer rule alone uses `--cidr`. Here `$ALB_SG`, `$GW_SG`, and `$DB_SG` hold the IDs of the load balancer, gateway, and Postgres groups.

```bash
aws ec2 authorize-security-group-ingress --group-id "$ALB_SG" \
  --protocol tcp --port 443 --cidr <your-corporate-cidr>
aws ec2 authorize-security-group-ingress --group-id "$GW_SG" \
  --protocol tcp --port 8080 --source-group "$ALB_SG"
aws ec2 authorize-security-group-ingress --group-id "$DB_SG" \
  --protocol tcp --port 5432 --source-group "$GW_SG"
```

When the gateway runs on Amazon EKS, `$ALB_SG` and `$GW_SG` aren't used.